**Q: My Claude API compaction block has no `tool_changes` key at all. I expected `[]`. Does the missing key prove that my tools never changed?**

It doesn't prove that. Under the Claude API's compact-2026-09-04 beta, a `compaction` block (a summary that stands in for earlier messages) leaves `tool_changes` absent in two cases: the summarized messages held no tool block, or the server did not record the changes. In those cases the field is omitted and is never returned as `[]`.

With `tool_changes` absent, the request's `tools` apply after the summary. If you still need the tool additions or removals from the summarized messages, send them yourself in a `role: "system"` message placed after the compaction block. Sending `tool_changes` back as `null` or `[]` also means absent.